**Two authorization requests that differ by one parameter**

Imagine two people adding the same connector in Claude. One picks **Use a different login** in the dialog box, and the other picks **Continue with Claude**. The connector's authorization server gets a request from Claude for each, but only the second asks it to bypass its login form and authenticate the person through Claude. That ask is expressed by the parameter `idp_hint=claude`, which the first request lacks. This behavior is part of the signing in with Claude beta and may change.